An administrator has many Slack channels to configure for Claude and would rather not edit them one by one in claude.ai. The needs might be a per-channel on/off switch, uniform behavior across a workspace, approval of each channel before Claude answers there, or configuration stored in a repository. If Terraform is already in use, Terraform is the way to manage Claude Tag. Otherwise the Claude Tag API (beta, Claude Enterprise organizations only) changes these settings, including instructions and model. Where a channel should follow its workspace and the organization's defaults, the setting needs no change.